Dispatch in Claude Cowork was retired for everyone, according to an entry in Anthropic's Claude changelog dated December 11, 2026. The changelog filed the entry under the label "Deprecated", listed Claude as the product, and gave Desktop as the affected surface. Its headline read "Dispatch in Claude Cowork is now retired".